Claude Academy, at academy.claude.com, gathers learning material about Claude and AI that used to live in several locations. Before it existed, courses ran on a separate course site. Other learning material was spread across two further places, claude.com and Anthropic's docs. With Claude Academy generally available, courses and tutorials sit together on one site.